**Telling who invoked a browser tool call**

A browser tool call in the beta Messages API of the Claude platform can come from the model directly or from a server tool acting on its behalf. Tool use blocks such as `BetaBrowserDoubleClickToolUseBlock` can record which of these parties invoked the call. They do so in an optional field named `caller`, typed as `BetaToolUseCaller`.

```
caller: optional BetaToolUseCaller
```